A weather-alert service has moved its Claude usage to a cloud provider's platform. The developer's workspace-setup script still carries its old `sk-ant-admin...` key and original address, and she needs to know what to change.

Two things change for Admin API calls on Claude Platform on AWS and on Claude Models on Google Cloud (Anthropic managed). First, requests go to the platform's base URL. On Claude Models on Google Cloud (Anthropic managed), that's the organization-level base URL. Second, requests use the platform's credentials instead of the usual Admin API credentials, which are a Console Admin API key, an `org:admin` access token, or an organization-scoped personal or service account key.

Each platform has its own list of callable Admin API endpoints. Her script's calls are covered on both: create, get, list, update, and archive on `/v1/organizations/workspaces`. She swaps the base URL and credentials.